Compiling a JSON output schema is a step at which the API can answer with status 429 or 529, and requests to Claude Opus 5.6 that get those errors should be retried. Token use also needs planning with strict tool use and structured outputs: the returned content can be smaller than the number of output tokens spent. Estimate the output, count thinking in that estimate, and allow roughly double in `max_tokens` (`maxTokens` in Java and PHP, `MaxTokens` in C# and Go).